**How Claude Enterprise logs an organization data export**

An export of organization data on Claude Enterprise is tracked at two points in the audit logs: once at the start and once at completion. The `created_at` column shows when each entry was written. The pair of events has a date added of July 15, 2025, and the entity type for each is n/a. The start is logged as `org_data_export_started`, while completion is logged as `org_data_export_completed`.